**Worked example: from a failing check to a status page incident with Checkly MCP**

Suppose an engineer has added the Checkly plugin (checkly-mcp) from the Claude marketplace and asks Claude why a check has been failing. The plugin is Checkly MCP, Checkly's official MCP (Model Context Protocol) server, which supplies named tools that an agent can call. The sequence below is one possible path, matched to the tool names in the marketplace listing.

1. **Look at the results.** The tool `list-check-results` covers several results, and `get-check-result` covers a single one.
2. **Put the failure in context.** For statistics and performance, the server has `list-check-stats` and `get-check-performance-summary`.
3. **Open the assets.** Result assets have a pair of tools: `list-check-result-assets` to list them and `fetch-check-result-asset` to fetch one. These first three steps use all six tools for check results and performance.
4. **Read the root cause analysis.** Checkly MCP has two tools for this, `get-root-cause-analysis` and `get-error-group-root-cause-analyses`.
5. **Find the status page.** The tools here are `list-status-pages` and `get-status-page`.
6. **See whether an incident already exists.** The tool `list-status-page-incidents` lists incidents, and `get-status-page-incident` gets one.
7. **Create an incident if the engineer wants one.** The tool for that is `create-status-page-incident`.

Steps 5 to 7 use all five status page and incident tools. Of the 13 tools in this example, 12 begin with list, get or fetch, and only the last begins with create.